The QuickDesign CLI skill permits Claude to switch from a fixed camera to multi-angle video only on an explicit request from the user. Examples of such a request are "alternate angles each segment" and "studio-style multi-cam UGC", where UGC means creator-style video. If Claude is unsure what the user wants, it asks through `AskUserQuestion`, the tool for presenting structured options, and offers two: Fixed camera, which is recommended for documentary UGC, and Multi-angle, which uses cinematic cuts.